**Glossary for reading a Claude API latency search report**

Reports from a measured latency search, in which many speed changes to a Claude API workload are weighed on an eval, use a small vocabulary with precise meanings.

**Baseline.** The current setup. It is among the configurations in every pass.

**Baseline run.** The opening run of the search. It contains the current setup and nothing else, executed twice side by side on the same tasks, before any candidate change is tried.

**Configuration.** One combination of model, effort and thinking.

**Quality bar.** The level of quality that a configuration must clear, either chosen by the user or left at the default, and always written down with its number. It controls what is kept and never what gets tested. One example of a test for clearing it asks that the lower end of the interval over tasks be at or above the bar.

**Tie.** The state of configurations that the pre-chosen test for a difference in seconds cannot tell apart. Higher quality wins a tie. After that comes lower cost, and last, fewer changes from the baseline.

**Set-aside tasks.** Tasks held back for the final re-run, the fresh pass that produces the reported numbers. They exist only when both the held-back set and the remaining set keep enough tasks for the chosen percentile. A report without them states that its final re-run was a fresh pass over the same tasks.